**Saving a performance review prompt in Claude Code**

A developer who keeps asking Claude Code to look for performance problems can store that request once as a reusable slash command. Anthropic showed one way in an article dated November 25, 2025 about CLAUDE.md files. Its prompt directs Claude to check caching, frontend performance, network and I/O, async and concurrency, memory management, algorithm efficiency, and database and data access. Whatever the user passes as an argument fills a placeholder at the very end of the file:

````markdown
**Code to review:**
```
$ARGUMENTS
```
````

The example file is named `performance-optimization.md`.